When a vendor refuses to change its AI terms, the team needs a next step for every 🔴 Critical and 🟠 Significant issue: either the playbook's fallback position or "escalate — outside fallback", routed according to the escalation table. Those steps appear under "If they won't move." Just before that heading, consolidated draft redlines await review with counsel ahead of any external sending, and critical issues lacking a fallback are marked for escalation in place of proposed wording. Both belong to the report of the `/vendor-ai-review` skill in the ai-governance-legal plugin of anthropics/claude-for-legal.